Not every workload suffers from short turns, as a developer of a bike-share booking app suspects after seeing no cut-offs from a Claude Fable 5.1 patching agent limited to 16,384 tokens. The limit is the output cap, and one Anthropic measurement fits that experience. On August 26, 2026, Claude Fable 5.1 at its default effort solved 94 of 100 SWE-bench Pro problems with a 16,384-token cap and 94 of 100 with a 64,000-token cap.

The result rests on one run per cap. The 100 problems are a stratified subset of a 482-problem set, and the scores are not comparable with that set's scores. On Anthropic's internal repository tasks, by contrast, the 16,384-token cap ended 117 Claude Fable 5.1 attempts. Running the app's own tasks under both caps shows which case it resembles.